Claude Duet, Anthropic's proactive agent app, can handle messages, invoices and payroll through connectors and plugins from the Claude Marketplace. It can find the Gmail and Slack messages that a user has missed and help reply to them. It can check Intuit QuickBooks or Stripe for unpaid invoices and draft reminders. In Gusto, it can prepare and run payroll with hours, bonuses and reimbursements filled in.